Because docx-js measures text in half-points, size 36 yields an 18pt bold company name, size 22 the 11pt bold section headers, size 18 the 9pt body, size 17 the 8.5pt table text and size 14 the 7pt italic footer. All of it is set in Arial on a portrait US Letter page with 1080 DXA (0.75-inch) margins on every side. These are the typography and layout defaults of the tear-sheet skill in the S&P Global plugin from anthropics/financial-services; individual templates override them through the Formatting Notes in their reference files.